Sixty-four characters is the longest a tool name can be if its MCP app is to pass review for the Claude connector directory. Length is not the only condition, since the name also has to use snake or kebab case. The requirement reads "≤ 64 characters, snake/kebab case" in the connector-directory submission checklist of `build-mcp-app`, a skill in the `mcp-server-dev` plugin in the anthropics/claude-plugins-official repository.